Not every project that needs structured JSON from Claude has to define a tool. The April 2024 Claude Cookbook recipe "Extracting structured JSON using Claude and tool use" relies on custom tools, which are definitions with a name, a description and a schema that Claude fills in. For the case where JSON is wanted with no tools involved, that recipe names a different cookbook to read: "How to enable JSON mode".